**What problem was the Claude apps gateway meant to fix? Couldn't teams already run Claude Code on Bedrock or Google Cloud?**

They could, but by Anthropic's account it took manual work in three areas. Before the Claude apps gateway arrived on June 29, 2026, running Claude Code on Amazon Bedrock or Google Cloud meant provisioning a cloud credential for each developer, pushing settings to every laptop by hand, and standing up separate tooling to see how much each developer spent. The gateway, a self-hosted control plane, addresses these by holding the upstream credential itself, distributing managed settings from the server, and reporting usage per user.